# Glossary: Vocabulary of a Claude API Cost Audit

These terms appear at the start of the Claude API cost-optimization workflow, invoked as `/claude-api cost-optimize`.

**Step 0.** The opening step of the workflow. It settles scope, quality bar, and baseline cost per task, using the request and the repository where they give an answer and the developer where they do not. The report states all three at the top, and the baseline value may read "pending Step 1" at first.

**Scope.** The code under audit, together with its traffic classes and its target platform. Files or directories named in the request are the scope. When nothing is named, scope covers every place the project calls the Claude API: request builders, agent loops, and batch jobs.

**Traffic class.** A distinct workload. An interactive path and a nightly job are two classes even when they use one API key. Cost per task blended across classes means nothing, so profiling, ranking, and validation each run per class.

**Quality bar.** The project's eval, test suite, or outcome checks for its LLM calls. A project that has none cannot tell savings from regressions.

**Free win.** A lever that lowers cost without lowering output quality, such as prompt caching. It is safe to propose even with no eval.

**Tradeoff.** A lever that exchanges cost for intelligence: budgets, effort, model choice, or multi-model architectures. With no eval, each is marked "needs an eval before applying".

**Baseline run.** A paid measurement that executes the project's eval or, if no eval exists, replays a representative sample of real requests. Regular input, cache writes, cache reads, and output are totaled per task. The expected cost, derived from token estimates and live pricing, is stated and approved before the run starts.